**What happens when a user types something wrong into a Claude Code plugin's settings, like a word where a number belongs? I'm looking at how plugin-dev's full parsing script handles it.**

The script warns and keeps running. In the complete example of `parsing-techniques.md`, from the plugin-settings skill in Anthropic's plugin-dev toolkit, a bad value is replaced with its default rather than ending the script. Two checks trigger this: `enabled` being neither `true` nor `false`, and `max_size` failing the regex `^[0-9]+$`. Each warning goes to stderr through `>&2`:

```bash
if [[ "$ENABLED" != "true" ]] && [[ "$ENABLED" != "false" ]]; then
  echo "⚠️  Invalid enabled value, using default" >&2
  ENABLED=true
fi

if ! [[ "$MAX_SIZE" =~ ^[0-9]+$ ]]; then
  echo "⚠️  Invalid max_size, using default" >&2
  MAX_SIZE=1000000
fi
```